**Q: A customer with their own bucket says their reviewer is away and they may miss a Safety Case deadline. Who do they tell, and by when?**

They tell you, the platform company that serves them, and they must do it before the response period ends. Under Enterprise Frontier Safeguards (EFS) on Claude Platform, a Safety Case has a 7-day response period, so the request for more time has to reach you inside those 7 days.

Answering in their place isn't an option, because you can't respond for a customer who holds their own bucket. They reply with a response file. Since Anthropic doesn't notify them of a Safety Case, they should also have alerts set up for new files.